**What `canUseTool` does not see (TypeScript Agent SDK)**

`canUseTool`, the custom permission callback of the TypeScript Agent SDK, is skipped for two kinds of tool call. The first is a call approved by an `allowedTools` entry or by an allow rule in settings. The second is a call that the permission mode approves, for example a file edit in `acceptEdits` mode. Both run without the callback being invoked. A `PreToolUse` hook is the way to check them, since it runs for those calls too.